The pitch-deck skill in Anthropic's Pitch Agent plugin lists typical font sizes for the larger text on a slide in its `formatting-standards.md` reference. A slide title is 40-48 pt bold, a subtitle or definition is 18-22 pt bold, section headers are 14-16 pt regular, and body text and bullets are 12-14 pt regular. These are typical ranges, to be adjusted to the specifications of the template.